**Reference: the 17 tools of the Jitter connector**

The Jitter connector in the Claude marketplace links Claude to Jitter, a motion design platform. Its listing names 17 tools, the operations Claude can call, and gives their names without describing their parameters. Grouped by name, they fall into three sets.

Files, folders and workspaces (seven tools):

```
create_file
list_files
create_folder
rename_folder
delete_folder
list_folders
list_workspaces
```

Media uploads, export and team libraries (five tools):

```
create_media_upload
complete_media_upload
get_export_url
listTeamLibraryTokens
manageTeamLibrary
```

The remaining five tools:

```
applyConf
searchConf
searchConfBatch
getEditorApiReference
screenshotNode
```

Two naming styles appear side by side. Ten names use underscores, such as `get_export_url` and `list_workspaces`, while seven use camel case, such as `manageTeamLibrary` and `searchConfBatch`. All seven tools in the file, folder and workspace set use underscores, and all five in the last set use camel case.

**Access conditions.** Using the connector requires a Jitter account. The user signs in through OAuth and approves access to their files. That approval covers write access, so that Claude can create and edit designs, and the listing says Claude's actions are limited to files in the user's own account.